Three kinds of tool call can wait for your decision in a Claude Managed Agents (beta) session: `BetaManagedAgentsAgentToolUseEvent`, `BetaManagedAgentsAgentMcpToolUseEvent` and `BetaManagedAgentsAgentCustomToolUseEvent`. Each needs an answer if its evaluated permission is `"ask"`. In C#, the answer names the call by ID and says `"allow"` or `"deny"`, in a `BetaManagedAgentsUserToolConfirmationEventParams`. For an MCP call, `McpServerName` tells your own `Approve` function which server the tool belongs to.

```csharp
if (e.Value is BetaManagedAgentsAgentMcpToolUseEvent call && e.EvaluatedPermission?.Raw() == "ask")
{
    bool ok = Approve($"{call.McpServerName}/{call.Name}", call.Input); // you write Approve
    BetaManagedAgentsEventParams answer = new BetaManagedAgentsUserToolConfirmationEventParams
    {
        ToolUseID = call.ID,
        Result = ok ? "allow" : "deny",
    };
    await client.Beta.Sessions.Events.Send(session.ID, new() { Events = [answer] });
}
```